After a disk fault on a lab computer, Claude Desktop reports missing or damaged files. Tomás, the graduate student who looks after the machine, is about to wipe it and start over.

A reinstall of one package is enough. The computer runs the offline package of Claude Desktop on third-party (3P), the Ubuntu `.deb` that includes the Claude CLI binary and the VM workspace bundle. Tomás first lists the damaged files, then reinstalls from the `.deb` of the version that is installed:

```bash
dpkg --verify claude-desktop
sudo apt install --reinstall ./claude-desktop-offline.deb
```

He restarts the app afterwards.

The second command differs when a device gets the package from the organization's own apt repository rather than from a copied file. On such a device, the reinstall names the package:

```bash
sudo apt-get install --reinstall claude-desktop
```